**A chart whose days arrive out of sequence**

Jonas is building a dashboard that plots daily token usage per model from left to right. He asked the Claude API's beta endpoint `GET /v1/organizations/analytics/usage` for `order_by=time`, yet the rows still came back ranked by size. The reason is that `time` takes effect only when `time_bucket_width` is set; without it, `time` is the same as `total_tokens`. With buckets, rows are ordered by time bucket in the `order` direction, newest first by default, so a chronological chart needs `order=asc`:

```
GET /v1/organizations/analytics/usage?starting_at=2026-03-01T00:00:00Z&ending_at=2026-03-15T00:00:00Z&time_bucket_width=1d&group_by[]=model&order_by=time&order=asc
```

Within each day, rows are sorted by `total_tokens`, highest first. Setting `time_bucket_width` also makes `ending_at` required. Jonas needs an API key with the `read:analytics` scope or an Admin API key, and the endpoint is unavailable (400 error) to organizations with HIPAA readiness enabled.